`/login` is the Claude Code command that developers run after an admin sets `billing_group_tag`, the `gateway.yaml` key that enables spend logging by group on a Claude apps gateway. Signing in again picks up the change. Developers who don't run it get the change when their sign-in renews, which can take up to `session.ttl_hours`. Spend logging by group requires Claude Code v2.1.327 or later on both gateway replicas and developers' machines.